**Q: Can I reuse the baseline from a 30-second MCP Inspector load test for a quick 10-second run at higher concurrency? Latency is latency, right?**

**A:** No, the Inspector refuses that comparison. A load run and the saved run given to `--load-baseline` must have the same shape: the same tool or scenario steps, concurrency, duration, request count, rate, open loop, connections, churn and stages. When anything on that list differs, the run exits `1` with `load_baseline_mismatch` and lists every difference, instead of comparing numbers that mean different things. Your change in duration and concurrency would both be listed. Save a separate baseline for the shorter configuration. A stepped run, which executes consecutive stages at several load levels, is compared stage by stage.